Reviewing the team list of an agent run, Callum, an engineer at a bicycle manufacturer, spots an entry that consists of little more than a model name. It looks nothing like the full agent definitions beside it, and he asks what role it plays.

The entry is an advisor. In the beta Managed Agents Sessions API on the Claude platform, `BetaManagedAgentsAdvisor` is a platform advisor roster entry: a model that the session's primary thread may consult mid-turn. It has two fields, `type: "advisor"` and `model`, a string holding the advisor model id.

Advisors can appear in the `agents` array of a `BetaManagedAgentsSessionMultiagentCoordinator`, alongside `BetaManagedAgentsSessionThreadAgent` entries. Callum identifies them by checking for `type` equal to `"advisor"`, then reads `model` to learn which model the primary thread may consult.